**Worked example: one campaign from draft to review with Email Campaigns & Newsletters - Poptin**

Suppose a marketer wants to run an email campaign using Email Campaigns & Newsletters - Poptin, a plugin in the Claude marketplace on claude.com. Its listing says it covers drafting and analyzing email marketing campaigns, sending test emails, and sending, scheduling, pausing, resuming, or deleting campaigns in Poptin. The work falls to two skills, which are named parts of the plugin with their own tasks. The order below is one illustration of how those tasks could line up.

1. The marketer begins by checking which segments are saved. Inspecting saved segments belongs to analyze-poptin-email-campaigns, which uses the connected Poptin account.
2. Next comes the draft. Creating, editing and designing a Poptin email campaign is the job of manage-poptin-email-campaigns.
3. Before launch, the same manage skill reviews launch readiness and sends an approved test.
4. When the draft is settled, manage-poptin-email-campaigns either sends the campaign or schedules it, and in both cases it does so with confirmation.
5. If plans change, the marketer can have the manage skill pause the existing campaign, resume it later, or delete it.
6. To see how the campaign did, the marketer returns to analyze-poptin-email-campaigns, which reviews Poptin email campaign performance through the connected account.

Steps 1 and 6 use the analyze skill, and steps 2 through 5 use the manage skill.